**Getting another model to take a request after a refusal**

A developer who wants a refused Claude API request to go to a different model has a choice of location for that handoff. It can occur on the server, or it can occur in the SDK that the application runs. Claude Platform calls the behavior fallback, and the term covers both placements, so an application is not limited to only the server or only the SDK.